Satispay, Italy's independent payment network, finished a code update roadmap well ahead of schedule while working with Claude. According to Anthropic's case study, the goals had been set for an 18-month horizon and were complete in 7 months. The pace was fast enough that an external consulting engagement, which had been brought in for this work, was no longer needed.